**The ambiguity in a `retries_exhausted` idle**

`retries_exhausted` is the idle stop reason for an agent that gave up on an error in Claude Managed Agents (beta). With dynamic workflow runs, it leaves a question open: the agent may have given up before reading a run's ending notice (the server's word that the run ended) or after, and the idle does not say which. It never counts as done. The client watches the session next. A return to `running` without client input means the agent is taking its turn on a notice, so the client waits for the following idle.